**I'd like my Claude Code mod to look at what other mods send to a model. Is there a hook for that, and what does it give me?**

Yes. Hook the `model.complete` event, which lets a mod inspect or change other mods' model requests. For a request with a text `prompt` and no `tools` or `from` option, the event `e` carries the text in these fields:

* `e.prompt` is always a string. If the caller passed an array of blocks, it holds the blocks' text concatenated in order.
* `e.system` is a string built the same way, or it's absent when the caller passed no `system`.
* `e.promptBlocks` and `e.systemBlocks` are the caller's own arrays. Each is present when the caller passed an array for that field.

Check that `e.system` exists before you read it.